A Model Context Protocol (MCP) server author who wants callers with different granted scopes to see different prompt templates can do so under specification version 2026-07-28. Credentials arrive with each request instead of being part of the connection's state, so filtering on them does not count as the forbidden per-connection variation. The server may therefore use the authorization on a `prompts/list` request to decide which prompts to include in its reply.